**I handle invoicing all day, and a colleague told me the Jaz Accounting plugin can only read invoices, not change or pay them. Is she right?**

She is mistaken. The Jaz Accounting listing in the Claude marketplace does include tools named for reading invoices: `list_invoices`, `search_invoices`, `get_invoice` and `download_invoice_pdf`. It also names tools that act on them: `create_invoice`, `update_invoice` and `delete_invoice`, plus `pay_invoice`, `finalize_invoice` and `apply_credits_to_invoice`. That makes ten invoice tools in these two groups, and six of them are named for creating or changing an invoice. Bills appear as well, since the plugin's tool list includes `list_bills`.